Some MCP tools only make sense after a setup step, as `query` and `list_tables` do after a database connection exists. The server should show them in `tools/list` from the start, give them a `connection_id` argument that `connect_database()` returns, and put the dependency in the input schema and description. Calling `query` without a valid ID yields an error telling the model to run `connect_database()` first. Revealing the tools only after connecting is no longer permitted by SEP-2567, the Model Context Protocol proposal created 2026-03-11.